Sending push notifications with personalized sounds from Claude is the purpose of one entry in the Claude marketplace. The notifications are sent via Vybit, a notification platform, and the entry describes itself as an integration between Claude and that platform. It appears among the marketplace's plugins under the name Vybit Notifications, at claude.com/marketplace/plugins/vybit-notifications.